**A colleague says a second model can never make a Claude app cheaper. Our jobs end in an output that can be checked, though. Is she right?**

She is right about the default but misses a documented exception. In an eval-driven cost-reduction search, where you cut spend at equal-or-better quality and measure it on an eval, multi-model designs are usually ruled out. A task that produces a visible, checkable artifact is one of the cases that earns a task-shape preflight, a check of whether the task suits a team of models at all. Verification transfers between models, while capability does not. The exception earns only the preflight: the team must still beat what one model delivers at the right effort setting.